# A Post-Close Timeline for Contract Work in the integration-management Skill

This timeline places the contract features of the integration-management skill, from the corporate-legal plugin in Anthropic's claude-for-legal repository, against the life of an M&A deal after closing.

**The close date.** A change of control clause may already have triggered on this day, which means a counterparty could hold a right to terminate that is already running.

**Contract import.** The attorney runs the Contract Assignment mode (Mode 2), which is kept separate from the main `--init` so that it can be run on its own:

```
/corporate-legal:integration-management --contracts [--deal [code]]
```

**Immediately after tiering.** Because of the termination risk, the skill tells Claude to display Tier 3, the change of control contracts, separately and prominently. The required action is to contact the counterparty immediately. Tier 4 contracts, which assign automatically or through an affiliate or successor provision, call for no outreach and are simply tracked.

**Whenever the contract list changes.** The same `--contracts` command can be re-run.

**At each reporting point.** The Status Report mode (Mode 3) reads the tracker as it currently stands:

```
/corporate-legal:integration-management --report [--deal [code]]
```

Its output covers a 2-3 sentence executive summary (overall status, biggest risk, key win since the last report), Required Consents, contract assignment by tier, the workplan that legal owns, blockers and decisions needed, and key dates coming up.

**Within Day 90.** This is the recommended timeline for obtaining consent on Tier 2 contracts, which are material, carry an assignment restriction, and are not named in the purchase agreement's Required Consents schedule.

**Rep survival expiry.** The date when survival of the representations and warranties ends appears among the report's key dates, together with a reminder to confirm there are no pending indemnification claims.